**Before and after: one field turns on caching in a TypeScript Claude API call**

A book club app asks `claude-opus-5-6` to summarize the same long reading guide each time a member opens it. The guide is held in a variable named `largeDocumentText`, and `client` is an `Anthropic` instance from `@anthropic-ai/sdk`.

*Before.* This version sends the guide with no caching requested:

```typescript
const response = await client.messages.create({
  model: "claude-opus-5-6",
  max_tokens: 16000,
  system: largeDocumentText,
  messages: [{ role: "user", content: "Summarize the key points" }],
});
```

*After.* A single property has been added:

```typescript
const response = await client.messages.create({
  model: "claude-opus-5-6",
  max_tokens: 16000,
  cache_control: { type: "ephemeral" },
  system: largeDocumentText,
  messages: [{ role: "user", content: "Summarize the key points" }],
});
```

*What changed.* The new field is called `cache_control`, and its value is an object with one property, `type`, set to the string `"ephemeral"`. It sits at the top level of the request, beside `model` and `max_tokens`. In that position it switches on automatic caching, which is the simplest form of prompt caching on the Claude API: the API takes the last cacheable block of the request and caches it.

*What to expect on the bill.* The first member to open the guide triggers a request at full cost. The requests that follow and repeat the cached context are cheaper, and the discount is limited to the part that was cached. About 90% off that part is a rough guide only. Cache read prices vary from one model to another, so a budget forecast cannot apply one percentage to every model.